**Two ways to run the same optimization of a Claude app, compared**

Consider two teams that use an eval to tune a Claude-powered app and hope to end up paying less. Both rely on an optimizer, the process that proposes a change each round. The table shows where their practices part.

| Practice | Team A | Team B |
|---|---|---|
| Registered objective | Quality only | Cost, subject to quality |
| Round proposal | Names the change | Adds a point estimate and an 80% interval per cell, for score and cost |
| Auto-retry scoring | Passes a case if either attempt passes | Disabled before any arm is trusted |
| Case that fails every round | More prompt rewriting | Grader audit first |

Team A's objective gives the optimizer no reason to save money, since an optimizer pursues exactly what is registered. One measured quality-only search ended with cost per deliverable 75% higher.

Team B's intervals make each round a correction of the optimizer's own predictions. Outcomes for every cell, meaning every configuration run that round, are checked against the intervals, and misses lead to shifted and wider intervals in the next proposal.

The two scoring rows decide whether the quality numbers can be believed at all. An arm, one configuration under test, should not be trusted while either-attempt scoring is on. Graders also err: re-grading reduced a claimed +9-point win to +3 in a measured case, which is why Team B suspects the grader when a failure persists. The 75% and +9-to-+3 figures are single measured cases, and each team has to measure on its own eval.